# Troubleshooting: Text Editor Calls No Longer Match After a Version Change

**Applies to:** the text editor tool in the beta Claude Messages API (`POST /v1/messages`).

**Symptom.** An application moved its text editor definition from `text_editor_20250124` to `text_editor_20250429`. Its handler still looks for tool calls named `str_replace_editor`, and that branch is no longer reached.

**Cause.** The tool's `name` is tied to its version. For `text_editor_20250429` the name is `"str_replace_based_edit_tool"`, and that string is what the model uses to call the tool and what appears in `tool_use` blocks, the content blocks that carry tool calls. Code comparing against the older name does not match it.

| `type` | `name` |
|---|---|
| `text_editor_20250124` | `str_replace_editor` |
| `text_editor_20250429` | `str_replace_based_edit_tool` |
| `text_editor_20250728` | `str_replace_based_edit_tool` |

**Fix.** Change `type` and `name` together in the definition, then update the handler's comparison to the new name.

Before:

```json
{"type": "text_editor_20250124", "name": "str_replace_editor"}
```

After:

```json
{"type": "text_editor_20250429", "name": "str_replace_based_edit_tool"}
```

**What can stay.** Both `text_editor_20250124` and `text_editor_20250429` require just those two fields, and their optional fields are the same: `allowed_callers`, `cache_control`, the booleans `defer_loading` and `strict`, and `input_examples`, which is an array of maps. Any of these already set on the older definition is also a valid field on the newer one.

**A later upgrade.** Going from `text_editor_20250429` to `text_editor_20250728` keeps the name `"str_replace_based_edit_tool"`, so a handler that matches on that name needs no second rename.